Three submissions reach a manufacturer's legal inbox. One describes a product already on sale, another a newly conceived mechanism used only in secret, and the third is hard to judge. The lawyer wonders which ones a quick review can settle.

The `invention-intake` skill in Anthropic's ip-legal plugin, from the anthropics/claude-for-legal repository, looks for the clear cases at both ends. Its obvious disqualifiers are that the invention is already on the market, was publicly disclosed two years ago, or is plainly an abstract idea. Its obvious go-aheads are a new mechanism, a technical advance, recent conception, and secret use.

The first submission matches a disqualifier and the second shows go-ahead signs, which warrant investigation without establishing patentability. The third falls between, and the skill says that everything in between needs a prior-art search and a registered practitioner's review.